Every Friday a data engineer copies figures by hand from an admin screen into the company's internal dashboard, trying to show how much each researcher uses Claude's science features. She would rather have a scheduled job fetch them person by person.

The Claude Enterprise Admin API fits, provided her organization is on an Enterprise plan, since it is available on Enterprise plans only. It returns Claude Science usage alongside the organization's other products. Per-member metrics come from this endpoint:

```
GET /v1/organizations/analytics/users
```

The Claude Science numbers are in the `science_metrics` object, which has the fields `distinct_session_count`, `message_count`, `delegation_count`, `remote_compute_job_count` and `skills_used_count`. Message counts cover only the closed standalone app, not use of the Claude Science plugin in Claude. The Admin API reference covers authentication and the full schema.